For a crossword hint app, a developer wants a Haiku model that can decide by itself when a cryptic clue deserves reasoning. She also wants a startup check that rejects any configured model unable to do so.

That ability is adaptive thinking on the Claude API: Claude determines per request whether to think and for how long, with `thinking` set to `{"type": "adaptive"}`. Exactly one Haiku model supports it, `claude-haiku-5-5`. The full set of 18 supported models, spanning the Opus, Sonnet, Haiku, Fable and Mythos families, works as a Python allowlist:

```python
ADAPTIVE_MODELS = {
    "claude-haiku-5-5",
    "claude-sonnet-4-6", "claude-sonnet-5", "claude-sonnet-5-5", "claude-sonnet-5-6",
    "claude-opus-4-6", "claude-opus-4-7", "claude-opus-4-8",
    "claude-opus-5", "claude-opus-5-5", "claude-opus-5-6",
    "claude-fable-5", "claude-fable-5-1", "claude-fable-5-2",
    "claude-mythos-preview", "claude-mythos-5", "claude-mythos-5-1", "claude-mythos-5-2",
}
```

Her check passes when the configured model ID is in `ADAPTIVE_MODELS` and stops the app otherwise.